**Detecting changes to a memory without fetching its text on Amazon Bedrock**

To tell whether a memory has changed, you don't need to fetch what it says. In the beta memory endpoints of the Claude API on Amazon Bedrock, a memory is a text document in a memory store, returned as a `BetaManagedAgentsMemory` object. A response under `view=basic` leaves `content` as `null`, yet two fields about that content are filled in whichever `view` applies. Those always-present fields, the ones to compare between responses, are `content_sha256` and `content_size_bytes`.